**The Edit form for a Claude Code Desktop scheduled task**

The **Edit** form opens from the pencil icon on a scheduled task's detail page in Claude Code Desktop. In it, a user can rewrite the **Description** that Desktop generated from the task's instructions, select **Worktree** so each run gets an isolated Git worktree (available when the folder is a Git repository), or change the schedule to **Manual** or **Custom**.